**On Windows I denied Bash in Claude Code, assuming it would fall back to PowerShell. Now Claude can't run any commands. What happened?**

There is no fallback. On Windows with Git Bash installed, removing the whole Bash tool switches off the PowerShell tool as well, and the session starts with no shell tool. `--disallowedTools Bash` does this, and so does a bare `Bash` or `Bash(*)` deny rule in a settings file. The warning reads:

```text
Denying Bash also turns off the PowerShell tool, so Claude has neither. To use PowerShell, set CLAUDE_CODE_USE_POWERSHELL_TOOL=1.
```

You may have missed it. Non-interactive mode with text output prints it on stderr at startup, but from v2.1.305 an interactive session writes it only to the debug log.